**A helper folder that vanishes after install**

Marta maintains three Claude Code plugins for her data team, and all three read formatting helpers from a sibling folder called `shared-utils`. While she develops with `claude --plugin-dir`, which loads a plugin straight from its source directory, everything runs. A teammate then installs one of the plugins and gets errors about `../shared-utils`.

The difference is where the files are loaded from. Claude Code copies an installed plugin into its cache and loads it from that copy. A path such as `../shared-utils` reaches outside the plugin's own directory, so in the cache it points at nothing.

Marta has two fixes. She can move the shared files inside the plugin directory, or she can reference them through a symlink placed inside the plugin directory.